# Questions and answers: group settings in Claude for Government

**Where are group settings edited?**
On the Config page, at **Settings > Config** in the admin portal. It is the page where tenant administrators and organization owners set session limits, product availability, telemetry and other product behavior, and it lists the same settings at the tenant and organization levels. A scope bar on the page states whose settings are being edited, and choosing a group there switches to that group.

**What counts as a group?**
A directory group, meaning one that your identity provider has pushed to Claude for Government over SCIM. Until the directory pushes a group, it doesn't show up in the scope bar.

**Who manages a group's settings?**
That depends on scope. Tenant administrators handle tenant-wide group settings, which fall between the tenant and the organization in the chain of levels. Organization owners handle organization group settings for their own organization, and those apply only to someone who is in both the group and that organization.

**Can every setting be given a group value?**
No. **Organization instructions**, **Organization Analytics connector**, **Analytics API** and **Tenant usage keys** accept values at the tenant and organization levels but at neither group level. Settings reserved for tenant administrators can't be set for a group either.

**Can an organization owner lock a setting for a group?**
Only the **Allowed connectors**, **Approved plugin sources** and **Blocked plugin sources** lists can be locked as organization group settings. A lock prevents lower levels from changing a setting, and one placed here reaches the people to whom that group's settings apply.